**Skill `description` length and file size in Claude for M365**

The `description` of an admin-provisioned skill, returned in the `skills` array of a bootstrap endpoint, should be short. Claude for M365 (the Claude Office add-ins deployed through third-party platforms) sends the name and description of every skill it keeps to the model with each request, so long descriptions add to the request's size and cost. The skill files themselves should also be small, since the add-in holds every skill it loads in memory.